**My understanding is that Claude's Canva connector can bring in a design from a web link, and that there's a separate way to see how the import is going. Have I got that right?**

You have. The Canva connector for Claude includes two tools for this job. The first, `import-design-from-url`, imports a design from a URL. The second, `get-design-import-from-url-status`, checks the status of that import. Both appear in the connector's tool list in the Claude marketplace on claude.com, and they are the only two of its 17 tools whose names mention importing. Export has a similar pairing in the same connector, where `export-design` is listed along with `get-design-export-status`.